**Troubleshooting: 400 errors when clearing fields in `agent_with_overrides`**

Applies to: creating a session in Claude Managed Agents (beta) with an `agent` object of `type: "agent_with_overrides"`, the form that alters an agent's configuration for a single session.

In this object, `null` clears a field, and an empty array does the same for list fields. Clearing `system` or `skills` is always permitted. The remaining three fields have restrictions, each reported as a 400 error. "Effective" below means the value that the session would end up with, whether inherited or overridden.

**The error is `agent_model_required`.**
Cause: `model` was set to `null`. A session cannot run without a model, so this field is never clearable.
Fix: remove the `model` key to inherit the agent's model, or supply a different model object.

**The request clears `tools` and is rejected.**
Cause: the session's effective `skills` list has entries, and skills depend on the `read` tool.
Fix: if the session needs its skills, don't clear `tools`. Clearing with `null` or `[]` is accepted when the effective `skills` is empty.

**The request clears `mcp_servers` and is rejected.**
Cause: the effective `tools` list still holds an `mcp_toolset` entry that refers to one of the agent's MCP servers.
Fix: add a `tools` override to the same request that leaves out those `mcp_toolset` entries. Because an override substitutes for the agent's list instead of merging with it, write out every tool that the session should keep.

**A `model` override with `effort` is rejected.**
Cause: the chosen model doesn't support that effort level.
Fix: pick a supported level, or omit `effort` from the override's `model` object to run at that model's default level.